**`limit` and `page` on Get Plugin Usage**

`limit` and `page` control pagination on the Claude API endpoint `GET /v1/organizations/analytics/plugins`. `limit` sets the number of results per page, from 1 to 1000, with a default of 100. `page` takes an opaque cursor copied from the `next_page` field of a previous response. In the example, `{cursor}` stands for that `next_page` value.

```
GET /v1/organizations/analytics/plugins?date=2026-03-02&limit=500&page={cursor}
```